**We deactivated a Compliance API key, yet it still shows up in `api_keys`. Can it still be used? Some entries have null fields too.**

It can't be used. The `api_keys` array returned by `GET /v1/compliance/organizations/{organization_id}/settings` in Anthropic's Compliance API keeps deactivated keys for audit visibility. Such a key has `is_active` set to false and cannot authenticate requests.

The nulls have defined meanings. `expires_at` gives the time when a key will stop authenticating, and it is null when the key does not expire. `created_by_id` identifies the user who created the key, and it is null in two cases: the key was created by automation, or its creator's account no longer exists. A null there doesn't tell you which of the two applies.